**Blocking external browsing for everyone in the desktop app**

Sometimes restricting Claude alone isn't the goal, and an organization wants nobody, person or Claude, reaching outside websites through the Claude desktop app's Browser pane. `browserExternalPageTools` won't achieve that, since it stops Claude's tools on external pages while users can still visit them. The right choice is `disableBrowserExternalNavigation`, set to the Boolean `true` in managed settings. Neither key has any effect in the Claude Code terminal CLI.